The 10-second buffer is part of how the Zoom plugin's oauth skill, in Anthropic's knowledge-work-plugins repository, caches Zoom S2S OAuth and Chatbot access tokens in Redis. The cached entry is set to expire 10 seconds before the token's actual expiration, and the skill's stated purpose is to prevent race conditions. In code, the buffer is the subtraction from `expires_in`, the value returned with the token:

```javascript
await client.setex('zoom_access_token', expires_in - 10, access_token);
```